**Why it works in code but not in the terminal**

Yuki, a mobile developer, can roll back her agent's edits from her TypeScript Claude Agent SDK app without trouble. Running `claude -p` with `--rewind-files` in a terminal, however, gives "File rewinding is not enabled", and she can't see what differs.

The difference is an environment variable, `CLAUDE_CODE_ENABLE_SDK_FILE_CHECKPOINTING`. File checkpointing, the feature that backs up edited files for later restore, depends on it for a non-interactive rewind. The SDK sets the variable internally, but only when the session performing the rewind has `enableFileCheckpointing` (TypeScript) or `enable_file_checkpointing` (Python) enabled. Yuki's app has that option on, so she never noticed. The bare Claude Code CLI never sets it, which means she has to supply it herself:

```bash
CLAUDE_CODE_ENABLE_SDK_FILE_CHECKPOINTING=true claude -p --resume <session-id> --rewind-files <checkpoint-uuid>
```